**Working across sessions in the Claude Desktop Code tab**

Working across sessions is Claude's ability, in the Code tab of Claude Desktop, to list your other Code tab sessions, read what each has been doing, and send messages between them. Claude can rename or archive a session as well. You ask in plain language, for instance "which session touched the auth refactor?" or "tell the payments session the schema changed". It covers local, SSH, and WSL sessions that the desktop app runs.